The `claude-code-fixed` folder on macOS holds a copy of the agent helper, the signed binary that Claude Desktop on third-party (3P) uses to run chats, tasks, and Code sessions. A Code session on the Mac can start the helper from this copy:

```
~/Library/Application Support/Claude-3p/claude-code-fixed/<a or b>/claude.app/Contents/MacOS/claude
```

The path stays the same when the helper updates, which spares the user from approving screen capture again in macOS after each update.